**Briefing: How Far Contact Manager for GoHighLevel Reaches Beyond Contacts**

**The plugin.** MakeBox AI lists Contact Manager for GoHighLevel in the Claude marketplace. The listing carries the Verified developer tier, which means that Anthropic has verified the developer's identity.

**What is installed.** There is one connector and there are seven skills. The connector is called Makebox Ghl and connects to mcp.makebox.ai. Six skills are about contacts: find-contacts, contact-card, find-duplicates, fill-empty-fields, add-contacts and change-many-contacts. The seventh is more-gohighlevel-tools.

**The wider toolset.** MakeBox AI says the plugin is not limited to contact work and that it opens all MakeBox tools for GoHighLevel. By the developer's figure, that is more than 700 actions. The areas it names are conversations, calendars, deals, workflows, invoices, emails, social posts and AI agents, and it adds that there are more.

**The skill for everything else.** Requests outside contacts go to more-gohighlevel-tools, which can read or change any other part of GoHighLevel. The same skill shows everything MakeBox can do there. According to its description, it is the one to use when no other installed skill fits.

**The plan.** The listing states that one MakeBox plan covers all the tools and all MakeBox plugins for GoHighLevel. Like the action count, this is MakeBox AI's own statement about its product.